To keep an API key out of source code during local development with the Claude API TypeScript SDK, let the client look up credentials itself. Set `ANTHROPIC_API_KEY`, or set `ANTHROPIC_AUTH_TOKEN`, or sign in with `ant auth login` so that a profile exists. Any one of the three is enough for the argument-free constructor, `new Anthropic()`.

```typescript
import Anthropic from "@anthropic-ai/sdk";

// Credentials: ANTHROPIC_API_KEY, ANTHROPIC_AUTH_TOKEN, or an `ant auth login` profile
const client = new Anthropic();
```